The migration is finished: Henrik has spent a month replacing the inventory service's database layer, and the branch is due to merge tomorrow. Quick checks along the way came back clean, yet the change is large enough that he suspects something slipped through.

This is the point to use ultrareview, a research preview feature of Claude Code. It gives a substantial change a deeper pass before merging and catches issues that a local `/code-review` might miss, because a larger fleet of reviewer agents explores the change in parallel in a cloud sandbox. From the repository, Henrik runs:

```text
/code-review ultra
```

The command reviews the diff between his current branch and the default branch, including uncommitted and staged changes. It requires a claude.ai account, takes roughly 5 to 15 minutes, and costs about $5 to $25 after any free runs.